**A newly added hook does nothing on a running runner**

If the reply-capturing Stop hook was placed in `~/.claude/` after a Claude Code self-hosted runner was already up, it stays inactive until that runner is restarted. The cause is the runner's one-time startup snapshot: `~/.claude/` is captured once as the process launches. In a CI job that tests a self-hosted environment (a Team and Enterprise public beta), put the hook installation step ahead of the step that launches the runner.